**Q: I assume Taokeh runs its own AI on its server to read the receipts that I pass along through Claude. Correct?**

That is mistaken. With the Taokeh connector, Claude is the one that reads your documents. According to Taokeh's listing in the Claude marketplace, Taokeh's server never calls a language model on connector requests. The server's part has three steps: it checks the fields that Claude sends, recomputes the arithmetic, and files the draft. For a receipt, then, Claude reads it and sends the fields, and the server checks and files them. The result is a pending draft that posts only after someone in the company approves it in Taokeh.